**Q: I found some 2024 notes from a teammate saying Claude took five images at a time, whether through the API or the website. Was the cap really the same in both places?**

No, the two limits differed. In the Claude documentation of that time, the Messages API allowed up to 20 images per request, while the claude.ai interface allowed up to 5 images per turn. Your teammate's figure of five matched claude.ai only, and an API request could carry four times as many.

These numbers appear in the evaluation log of the Claude Cookbook guide "Retrieval augmented generation", published July 2, 2024. They describe the limits as documented then, so treat them as dated figures. The units also differ: the API limit counted per request, and the claude.ai limit counted per turn.